### Checking the ID before sending to a cloud session

A Claude Code cloud session's claude.ai/code URL is the reference to use when the CLI can't locate the session you named. The value passed to `claude --cloud <session-id>`, whether an ID or a URL, has to match a session that you have access to. When it matches none, Claude Code reports the problem as `Session not found: <id>`, and the remedy is to check your value against that URL.